**Saving again with no changes is a real fix**

Clicking **Save** a second time on the Data retention page, without editing anything, is the remedy when a workspace's side panel on the Claude Console's Workspaces page doesn't show **My organization** under **Case review by**. That value confirms that saving the workspace with your customer-owned Google Cloud Storage bucket switched off Anthropic Human Review, a change that may need up to 2 hours. If you can't save, or the value still differs, hold real traffic and contact your Anthropic account team. This applies to Enterprise Frontier Safeguards (EFS), in beta.